**Retiring a finished proof of concept**

The trial of a chess-coaching agent is over, and its developer wants every test agent, conversation and generated file gone. An ordinary shutdown left the database and files in place.

Permanent erasure on the development Docker Compose stack of self-hosted Claude Managed Agents takes two commands in order. The first deletes the database, and the second deletes the session volumes, which hold the sessions' files:

```bash
docker compose down --remove-orphans -v
docker volume rm $(docker volume ls -q --filter label=cma-server.project=cma-server)
```

Check the project name beforehand. Anyone who set their own Compose project name must export it as `COMPOSE_PROJECT_NAME`, and must also replace `cma-server` after `project=` in the second command with that name. Skipping either change means that the commands can delete another stack's data.